A freelancer marketplace sets up a separate holder of tool logins for each client project, so that its assistant can reach that client's chat workspace. One project has wrapped up, and the developer wants to shelve that holder from the project-closing script. In Claude Managed Agents (beta), the holder is a vault: a store of credentials for MCP servers that sessions attach through `vaultIDs`. The PHP SDK archives a vault with one call:

```php
$client->beta->vaults->archive($vault->id);
```

The argument is the vault's ID, passed positionally, which starts with `vlt_`. It is the same ID that `$client->beta->vaults->create` returned when the project was set up, so the developer saves it with the project record and reads it back when closing the project. The method lives under the `beta` namespace, like the other vault calls.